**Why a revision date sent to Claude never appears in a citation**

A developer attaches a revision date to a policy document as metadata and notices that no citation from the Claude API ever points to it. That is expected when the date sits in `title` or `context`, two optional fields passed to the model but not used toward cited content. Metadata fits well in `context`, as plain text or stringified JSON, given the length limit on `title`. If the date must be citable, it has to move into the document block's `source` content.